**Webhooks or an API lookup: which is the better way to measure Zoom Video SDK usage?**

The minutes-calculation guide in the Zoom plugin for Claude recommends the Session Quality API. That is its Method 1, marked "Recommended" and described as the "Most accurate method using Zoom's built-in analytics." Real-time webhook tracking appears as Method 2, which records usage as sessions happen. Both methods produce participant-minutes, the Video SDK billing unit, calculated as the sum of each participant's time in a session. The accuracy ranking is the guide's own claim. The plugin lives at `partner-built/zoom-plugin` in the anthropics/knowledge-work-plugins GitHub repository.